An engineering manager at an insurance brokerage, whose company pays for Claude Enterprise per seat, tries to work out what a token costs for a policy-summary tool. The spend and token reports seem to describe far less activity than she expected.

Her plan type explains the gap. On seat-based Claude Enterprise plans, both of these Usage and Cost Analytics API endpoints reflect usage credits only:

```
GET /v1/organizations/analytics/cost
GET /v1/organizations/analytics/usage
```

The usual technique of dividing `/cost` amounts (in cents) by matching `/usage` token counts may therefore not yield per-token rates for her organization. Anthropic's current Pricing page lists per-model rates and multipliers. When that page cannot be fetched and the reports do not allow a derivation, she should get the current rates from someone who has them rather than fill them in from memory.